**Claude Opus 5 context window**

Claude Opus 5 has a 1M token context window. That figure is both the default and the maximum, so the window a developer gets by default is already the largest one available for this model. Instruction following, tool calling, and reasoning in Claude Opus 5 stay consistent throughout the window, which supports long-context work on Claude Platform.